**Rolling back a bad edit from Claude**

*Claude made a wrong change with `text_editor_20250728`. An old tutorial says the tool has a built-in undo. How do I enable it?*

That version has no undo to enable. The tutorial describes `undo_edit`, a command that shipped with the first text editor tool, `text_editor_20241022`, on October 22, 2024. Anthropic removed it in `text_editor_20250429` on April 29, 2025, and `text_editor_20250728`, released July 28, 2025, did not restore it. The commands you handle with `text_editor_20250728` are `view`, `str_replace`, `create` and `insert`.

To make edits reversible, have your application copy each file before Claude edits it, especially for important or production code. Keep those backups outside the directories that Claude can edit.